**So all of Quantium's code is written by AI now?**

Not all of it. Anthropic's case study on Quantium reported that, after adopting Claude, the company's top-performing technical teams had the majority of their code written by AI, and that tasks that previously took days were being completed in hours. The claim applies to those top teams and to a majority of their code. For the company as a whole, AI-driven development for the vast majority of all coding work was a target Quantium was working toward, and the case study described adoption as rapidly expanding across teams.